Some members of a health plan join, drop off for a few months, and later come back. An enrollment analyst helping to prepare data for a fraud review needs to know how to record such a history. The canonical schema of the fraud-detection skill in Anthropic's anthropics/healthcare repository uses the `enrollment` table, which its LOAD-CLAIMS.md guide calls the coverage timeline. The table holds one row per contiguous coverage span, so a person who left and returned gets a row for each unbroken period. Its columns are `bene_id`, `plan_id`, `program`, `enrolled_state`, `effective_from`, `effective_to` and `term_reason`. The `effective_from` and `effective_to` values bound each span, and `bene_id` identifies the person, who appears once in the separate `members` table. The data comes from the payer's member master / 834 enrollment feed.